Which tools does a Claude Code subagent have when Claude brings it back after it finished? It has the tool set from the place where it first ran. The prompt cache warmed by that original run can also remain readable to it. Both behaviors belong to resuming, which Claude triggers by messaging the existing subagent with `SendMessage`.